Why does an agent that takes twice as many turns cost much more than twice as much on the Claude API? Task cost tracks approximately the square of turn count. The cause is resending: nothing from earlier in the task is left out of later requests, so the tool definitions, the system prompt and all prior turns go out again every time. By the end of a task that runs for 40 turns, its opening turn has been transmitted 40 times.